**Labeling telemetry and setting newer Claude Desktop policies through the gateway**

Fixed labels can be attached to the telemetry that comes from Claude Desktop and `/login` sessions. The Claude apps gateway config key for this is `telemetry.resource_attributes`, which arrived with Claude Code 2.1.281 on September 23, 2026. Administrators who want to set newer Claude Desktop keys through the gateway also got support in that version: `blockReadsOutsideWorkingDirectories` and `disableBypassPermissionsMode` are among the keys that became usable in `desktop` policy blocks.